**My deploy script (Python) should register a custom skill and log both its ID and its newest version. Is there a helper for reading the directory, and where do those values come back?**

The Python SDK has a helper, `files_from_dir`, imported from `anthropic.lib`. Pass it the path of the skill directory, which holds `SKILL.md` and any supporting files, and hand the result to `client.skills.create` as `files`:

```python
import anthropic
from anthropic.lib import files_from_dir

client = anthropic.Anthropic()

skill = client.skills.create(
    files=files_from_dir("example_skill"),
)

print(f"Created skill: {skill.id}")
print(f"Latest version: {skill.latest_version_id}")
```

The returned object carries both values: `skill.id` and `skill.latest_version_id`. The first is the `skill_*` ID that you reference when attaching the skill to an agent in Claude Managed Agents (beta). On Amazon Bedrock, agents get skills from folders instead of the Skills API.